An Inference hooks file check (beta, Claude Enterprise) handles a covered claude.ai upload in a fixed order when **Check files** and **Enforce verdicts** are on, outside shadow mode and inside the rollout percentage. Anthropic first tests the file against the organization's size limit. Next it reads the file's sensitivity labels, and then it sends the request, called a file frame, to the AI security server. The upload waits while the server returns a verdict within the **File verdict timeout (ms)** that the organization set.